An export script that assumes attachments arrive chronologically will be wrong for some claude.ai projects. In the new projects experience, the Compliance API orders a project's attachments by file path. Other projects return the earliest `created_at` first, with `id` settling any tie. The projects themselves are listed from earliest created to latest. These orderings apply to List project attachments and List projects, which are available to Claude Enterprise organizations.